`"type": "custom"` marks an entry in an agent's `tools` as a custom tool in Claude Managed Agents (beta), meaning that your own code runs it. The entry also carries `name`, `description` and `input_schema`. This declaration defines an order lookup with one required string input, `order_id`:

```json
{
  "type": "custom",
  "name": "get_order_status",
  "description": "Look up an order in the internal fulfillment system by order ID.",
  "input_schema": {
    "type": "object",
    "properties": {
      "order_id": { "type": "string", "description": "The order ID" }
    },
    "required": ["order_id"]
  }
}
```